The method `client.beta.sessions.resources.update` rotates the GitHub token of a repository on a Claude Managed Agents (beta) session that is already running. It takes the resource's ID, returned at session creation and by `resources.list()`, plus the session ID and the new `authorization_token`. Changing which repositories are mounted still requires a new session. In TypeScript:

```ts
await client.beta.sessions.resources.update(resourceId, {
  session_id: session.id,
  authorization_token: newToken,
});
```